"Self-hosted Claude Managed Agents" and "self-hosted sandbox" name different things. The sandbox option moves only tool execution to your machines. The former has you operate the complete Managed Agents (beta) service, with agents, sessions, and session history stored on your infrastructure. Even then, every model request sends Anthropic the conversation history and tool results by default. Access is arranged through your Anthropic account team.